The "Link your Claude organization" button is how a customer starts linking under Linked billing, the Claude Platform beta feature that lets customers pay for a product's Claude API usage. The developer creates a user profile for the customer, which is a record in the developer's organization that stands for that customer. Someone at the customer clicks the button inside the developer's product, then approves the developer's app on Claude's approval page.